**Connector shows as connected. Anything else to verify or clean up?**

*Ran connector sign-up with Claude (beta) against my test server and landed back in Claude, connected. Calling it a win?*

Almost. Returning to Claude with the connector connected after you allow access is the last result to look for, but confirm the earlier ones too. After you signed in with the test Claude account, you should have seen, in order:

1. Claude's approval page.
2. Your sign-up steps, if you have any.
3. Your permission screen, where the person allows Claude to access their account.

Check as well that your privacy policy and terms appeared before the account was created. To finish, remove the custom connector that you added to Claude for the test.